Claude Cowork produces a better prototype draft with two small practices. The first is to drop an example you like into the working folder, the local folder Cowork reads from, so that Cowork matches its structure and voice. The second is to add the phrase "flag anything you're not confident about" to the prompt, which tells you where to look first when you review the draft.